A lookup table, a schema, a diagram, an example image, a document template and a configuration template have something in common when they ship with a skill: they are static resources. The Agent Skills format groups them as data files, images and templates, and recommends one folder for all of them. That folder is `assets/`, an optional subdirectory that an author adds beside `SKILL.md` when the skill has such material.